Lot sheets at a small auction house matter only until the next day's sale closes. The developer of its Go bidding assistant keeps a spreadsheet of which documents sent to Claude are stale and would prefer to give each one an end time as it goes up.

The Files API on Claude Platform supports this through `ExpiresInSeconds` in `anthropic.FileUploadParams`. Wrap the number in `anthropic.Int`; 86400 seconds is one day from upload. Here `sheet` is an open file:

```go
meta, err := client.Files.Upload(ctx, anthropic.FileUploadParams{
    File:             anthropic.File(sheet, "lots.pdf", "application/pdf"),
    ExpiresInSeconds: anthropic.Int(86400),
})
```

The value is fixed at upload, so a postponed sale can't be handled by changing it later. Expiry also doesn't guarantee deletion. `client.Files` works with no beta header on Go SDK 1.65.0 or later.